**Q: Does Claude Code's telemetry mod only check the opt-out settings at launch? I figure if I move to a gateway mid-session it keeps sending until I restart.**

It does not keep sending. The `telemetry` mod built into Claude Code reads its off-switches, such as `DISABLE_TELEMETRY`, an unmanaged third-party provider or a cloud gateway, through `$.env` and `$.settings` before every batch it would send. A session that has since moved to a third-party provider or a gateway therefore sends nothing more, with no restart needed. When the switches cannot be read at all, the mod sends nothing either.